**`items.capabilities.context_management`**

`context_management` is the capability object in the Anthropic Terraform provider's `anthropic_models` data source that describes a model's context management support and the strategies available for it. It has four read-only members. One is the Boolean `supported`, and the other three are nested attributes, each named after a strategy: `clear_thinking_20251015`, `clear_tool_uses_20250919` and `compact_20260112`.

```
items.capabilities.context_management
  supported                 (Boolean)
  clear_thinking_20251015   (Attributes)
  clear_tool_uses_20250919  (Attributes)
  compact_20260112          (Attributes)
```